**Fast mode in Claude Code under the HIPAA configuration**

Fast mode in Claude Code, which is in research preview, is not covered by Anthropic's Business Associate Agreement (BAA), even in a Claude Enterprise organization that has applied the HIPAA configuration to bring local Claude Code and Cowork under the BAA. Members must keep protected health information (PHI) out of it. Fast mode is off until an Owner turns it on in Organization settings > Claude Code, and applying the HIPAA configuration leaves that setting as it was.